**Do I need to write my own Job manifest to renew an MCP tunnel server certificate on Kubernetes? Helm install, Claude Enterprise.**

No manifest is required. The Helm install includes a CronJob named `mcp-tunnel-cert-renew`, and you create a one-off Job from it, wait, read the log and clean up:

```bash
kubectl -n mcp-tunnel create job renew-now --from=cronjob/mcp-tunnel-cert-renew
kubectl -n mcp-tunnel wait --for=condition=complete job/renew-now --timeout=120s
kubectl -n mcp-tunnel logs job/renew-now
kubectl -n mcp-tunnel delete job renew-now
```

This applies when the tunnel's setup component issued the certificate; one that you issue is yours to renew. If the last setup run failed, run setup again first. Success shows as `certificate renewal completed successfully`. Replace `mcp-tunnel` throughout if your install has another name.